The `anthropic[aws]` extra of the Anthropic Python SDK is what to install for Claude Platform on AWS, the Anthropic-operated access to Claude through AWS:

```
pip install -U "anthropic[aws]"
```

The client class is `AnthropicAWS`. Called with no arguments, it reads the region from `AWS_REGION` and the workspace ID from `ANTHROPIC_AWS_WORKSPACE_ID`; neither has a default fallback.

```python
from anthropic import AnthropicAWS

client = AnthropicAWS()
client.messages.create(
    model="claude-opus-5-6",
    max_tokens=1024,
    messages=[{"role": "user", "content": "Hello"}],
)
```

The model ID is the bare first-party string.